# Troubleshooting: reported tokens fall short of the bill after enabling compaction

**Symptom.** A Python research agent on `claude-opus-5-6` logs `usage.input_tokens` and `usage.output_tokens` for each Messages API call. Since threshold compaction was turned on, the logged totals are lower than the billed tokens. Threshold compaction is the beta feature that summarizes older context automatically at a token threshold. A typical request, shown without tools, looks like this:

```python
response = client.beta.messages.create(
    betas=["compact-2026-01-12"],
    model="claude-opus-5-6",
    max_tokens=16000,
    system=[
        {
            "type": "text",
            "text": "You are a helpful coding assistant...",
            "cache_control": {"type": "ephemeral"},
        }
    ],
    messages=messages,
    context_management={"edits": [{"type": "compact_20260112"}]},
)
```

The `cache_control` marker in that call caches the system prompt separately from the conversation. It is correct and is not the cause.

**Cause.** The two top-level fields leave out the compaction step and sum only the other iterations. A response can show 23,000 input and 1,000 output tokens at the top while its `compaction` iteration consumed a further 180,000 input and 3,500 output tokens.

**Aggravating factor.** An agent that uses server tools, web search for example, has the trigger tested at the start of every sampling iteration. One request might therefore be compacted more than once, depending on the trigger value and the volume of output.

**Fix.** Total the tokens across all entries of `usage.iterations`, and use that sum for cost tracking and usage audits.

**Related mistake.** That sum measures consumption and should not be treated as context size. To see how large the effective context is after compaction, read the token counts of the final entry in `usage.iterations`.